A confidentiality obligation covering an AI system's capabilities can stop a company from making a disclosure to affected parties that its own AI policy requires. Separately, a vendor may be absent from the company's approved vendor list or present on its blocklist. Both situations count as common mismatches between policy and vendor terms in the AI policy consistency check of the `/vendor-ai-review` skill, which ships in the ai-governance-legal plugin of the anthropics/claude-for-legal repository.